A legal operations analyst plans to sort a review grid and build pivot tables and conditional counts from it. He wants formulas he can read later and colors that stay meaningful after sorting.

The Google Sheets spec of the tabular-review skill, in the corporate-legal plugin of Anthropic's claude-for-legal repository, addresses both. It recommends defining a named range over each column, so that downstream formulas such as pivot tables and conditional counts are readable. For color, it describes writing a hidden `_state` column for each data column. Conditional formatting rules can then drive the color coding from that hidden column, following states such as `answered`, `unclear`, `needs_review` and `not_present`. The spec says this is cleaner than formatting each cell individually and that it survives sorting.